**How a selection in fullscreen Claude Code reaches your clipboard**

Text you select with the mouse in Claude Code's research-preview fullscreen rendering ends up on the system clipboard, and a toast shown after every copy tells you the route it took. Over SSH that route is the fallback, OSC 52 escape sequences. In tmux the paste buffer receives a copy as well. Locally, Windows and WSL go through PowerShell `Set-Clipboard` and macOS through `pbcopy`. Linux fills the PRIMARY selection along with the clipboard, which keeps middle-click paste working, using `wl-copy` under Wayland or an installed `xclip` or `xsel` under X11.